**Reviewing our Inference hooks config for loopholes. What happens to oversized files, and could staff game it?**

Look at **Files over the limit** under **Check files** (beta). It decides the fate of a covered file that exceeds **Largest file size (MB)** in Inference hooks for Claude Enterprise.

- **Block (default)** refuses the file, except in shadow mode or when the file falls outside the rollout percentage.
- **Allow with no check** passes the file without sending a file frame, so your AI security server gets no chance to rule on it through a file check.

The second option is the loophole. A member can skip the check by making a file larger than the limit. With a 10 MB limit, for example, padding a covered document to 11 MB avoids the file check.